Between signing and closing, the target company loses a large customer, and the buyer's head of corporate development asks counsel whether this affects the obligation to close. The question turns on a material-adverse-effect or material-adverse-change (MAE/MAC) closing condition. According to the closing-checklist skill in the corporate-legal plugin of Anthropic's claude-for-legal repository, MAC/MAE framing is negotiated rather than standard, and Delaware, New York and other jurisdictions treat carve-outs and quantitative tests differently. The skill therefore gives Claude two steps to take before flagging an event as a potential MAC trigger. First, it pulls the defined term from the purchase agreement itself. Second, it researches how the governing law interprets the specific language used. Whatever is flagged about the lost customer remains a draft that a lawyer reviews, verifies and decides on.